**Q: I've moved from a site role to the sponsor side. My understanding is that the sponsor just labels every serious event a suspected adverse reaction and reports it. Have I got that right?**

No, the sponsor's standard is narrower. Under 21 CFR 312.32(c)(1), as quoted in the FDA clinical protocol template of Anthropic's clinical-trial-protocol skill, "The sponsor must report any suspected adverse reaction that is both serious and unexpected." Both conditions have to be met. The regulation adds that the sponsor must report an adverse event as a suspected adverse reaction only if there is evidence to suggest a causal relationship between the drug and the event. This differs from the investigator's duty under 21 CFR 312.64(b), which covers serious adverse events whether or not they are considered drug related.